**`isError: true` after an unfinished link elicitation**

A result with `isError: true` is a tool error, and it's the response a Model Context Protocol (MCP) server should give Claude when a link elicitation's work isn't complete. In a link elicitation on specification version 2026-07-28, the person opens the server's page in a browser, and when they continue, Claude sends the tool call again. If the work on the page is unfinished, the tool error should say what is missing. Returning the same link request is a mistake, because the person then sees an identical request with no explanation.